**Q: Which cache write rate does fallback credit use when it values my cache? Finance wants to reproduce the savings figure.**

The 5-minute cache write price. Fallback credit, a beta feature of Claude Platform (header `fallback-credit-2026-07-01`), lets a refused request be retried on a fallback model with the previously cached tokens billed as cache reads, and it values the cache at that 5-minute rate. As an illustration in USD, take 100,000 cached tokens retried on Claude Opus 4.8. As 5-minute cache writes at $6.25 per million they would cost $0.625. As cache reads at $0.50 per million they cost $0.05. The gap is $0.575. Those rates belong to Claude Opus 4.8, so substitute the prices of whichever fallback model you use.